Crunchbase MCP, listed in the Claude marketplace, is backed by Crunchbase's dataset, which the company claims is unique in what it brings together. Crunchbase calls it "The only dataset combining the aggregated activity of 80M users, 1,000+ public sources, and 600k+ data team members, VC partners, and subject-matter experts." Both the numbers and the statement that no other dataset combines these inputs are Crunchbase's own claims.